**Comparing the GREEN, YELLOW and RED reports of nda-review**

In Anthropic's claude-for-legal repository, the commercial-legal plugin's nda-review skill defines a separate report for each NDA triage result. All three open the same way: Claude is told to prepend the work-product header from the `## Outputs` section of the plugin's CLAUDE.md config, and that header differs by the user role set in `## Who's using this`. The reports then diverge. "Playbook" below means the team's positions stored in that config, and CLM refers to the team's contract lifecycle management system.

| | GREEN | YELLOW | RED |
|---|---|---|---|
| Executive summary | No red flags identified under the playbook | One-line actionable edits | One-line actionable edits |
| Detail | Table of each playbook check, its pass/fail status and its playbook reference | Each flagged item with section, what it is, why flagged and risk ratings, plus a table of passed checks | Each critical issue with an exact quote, the specific risk, the playbook position violated and risk ratings |
| Suggested handling | Signature per standard process | Accept, push back, or depends on deal context | Use our paper instead, push back with specific language, or walk |
| Next step | Submit to the CLM standard NDA workflow, or send to the approver named in the config for signature | Ask the approver about the flagged items, then route to signature if they're okay with it | Send the triage to the GC (general counsel) or named escalation person |

For a YELLOW item, the "why flagged" line names the playbook position it hits or says the playbook is silent. The RED report adds two prohibitions: the NDA is not sent to the CLM or approvals workflow, and the counterparty is not told the company will sign.